**Design note: rolling out the Medidata connector to a clinical study team on Claude Team or Enterprise**

**Purpose.** The team is a customer of Medidata, which supplies clinical trial solutions to the life sciences industry. The Medidata connector is a remote connector that gives Claude a link to the team's Medidata platform data. The goals are better-optimized site selection and more streamlined platform support.

**Intended users.** The connector is meant for four roles:

- *Clinical Feasibility Leads/Strategists* set global site criteria and confirm that a proposed site list fits recruitment goals and protocol requirements.
- *Site Selection Managers/Specialists* assemble preliminary site and investigator lists and turn feasibility survey responses into ranked selection packs for sponsor review.
- *Country Managers* validate proposed sites locally, vetting investigator interest and workload.
- *Study Managers* review the final recommendations and act as the final decision-makers on site approvals.

**Data available for site selection.** Through the connector's Site Ranking service, Claude can reach standardized site data, population/country data, and aggregated historical operational enrollment data. The service ranks sites by predicted enrollment rate from inputs such as planned phase and indication.

**Constraint.** Site Ranking requires a subscription to Medidata's Intelligent Trials/Study Feasibility application, and queries must match the access that the subscription grants. The connector's other service, Platform Help, is available to all Medidata platform users.

**Installation.** On the Team and Enterprise plans, an Organization Owner adds the connector. The Owner goes to Admin settings > Connectors, clicks "Browse connectors", clicks "Medidata", and then clicks "Add to your team".